**How to grade runs and build a benchmark with the skill-creator skill**

These steps from the skill-creator skill (Anthropic's claude-plugins-official GitHub repository) apply after all test runs of an iteration have finished. Each test case has a run with the skill and a baseline run, along with assertions, the checks applied to the outputs.

**1. Grade.** Spawn a grader subagent, or grade inline. The grader reads `agents/grader.md` and evaluates each assertion against the outputs. Save the results as `grading.json` in each run directory.

**2. Use the exact field names.** The expectations array in `grading.json` must use the fields `text`, `passed` and `evidence`. Variants such as `name`/`met`/`details` are not accepted substitutes, since the eval viewer depends on these exact names.

**3. Aggregate.** From the skill-creator directory, run the aggregation script, where `<workspace>` is the results directory and `N` is the iteration number:

```bash
python -m scripts.aggregate_benchmark <workspace>/iteration-N --skill-name <name>
```

Two files come out, `benchmark.json` and `benchmark.md`. They report pass_rate, time and tokens for each configuration, expressed as mean ± stddev, together with the delta.

**4. If the script is not used.** When `benchmark.json` is generated manually, consult `references/schemas.md`, which gives the exact schema that the viewer expects. Put each with_skill version ahead of its baseline counterpart.